An employment lawyer who practices alone opens a setup template and finds headings about accounting reserves and audit committee reports. None of it describes his work, and he asks whether that language will land in his own profile.

It should not. The cold-start-interview skill of the litigation-legal plugin (GitHub repository anthropics/claude-for-legal) writes each user's practice profile from one template, and some template sections carry vocabulary that fits only in-house counsel, such as "ASC 450 reserves" or "board / audit committee memo". For any role other than in-house, the skill gives Claude two options: omit the section, or translate the vocabulary into the equivalent solo or firm-associate concept. A board memo, for example, becomes a client update letter for a solo.

The skill is explicit about the solo case: "Do not carry the accounting-standard language into a solo profile."